A homeowner has spent ten turns describing a roof and electricity bills to a solar-quote assistant, and now says, "Go ahead and price it." Claude needs to call several pricing tools in a row, and the developer is about to hand-write that loop and copy the history into it.

The chat runs on the SDK helper for message threads, a Claude API beta (header `message-threads-2026-08-12`) that keeps the conversation on the server and sends only new messages per turn. The helper can start the SDK's beta tool runner on that same thread, with no copying:

| SDK | Call |
| --- | --- |
| Python | `thread.tool_runner()` |
| TypeScript, Java | `thread.toolRunner()` |
| C# | `thread.ToolRunner(tools)` |
| Go | `thread.NewToolRunner(tools)` |
| PHP | `$thread->toolRunner()` |
| Ruby | `thread.tool_runner` |

Because the helper refuses a turn that changes `tools` once a thread has a response, the pricing tools belong in the thread from its creation.